The `client=` argument on the agent is where the Messages API runtimes in Anthropic's commerce-agents repository choose their platform. With nothing passed, the Anthropic API is the default. The client for each other platform is:

```
GCP Vertex AI      AsyncAnthropicVertex
AWS Bedrock        AsyncAnthropicBedrockMantle or AsyncAnthropicBedrock
Microsoft Foundry  AsyncAnthropicFoundry
In-house gateway   AsyncAnthropic(base_url=..., auth_token=...)
```

Bedrock is the only platform in this list with two client options.